Each Amazon Bedrock listing carries two Mythos versions for summarizing early turns while keeping late ones intact, and Claude Mythos 5.1 is the one they have in common. Plain Bedrock pairs it with Mythos 5, and bedrock-runtime pairs it with Mythos 5.2. All three numbered versions appear together on Google Cloud (Google managed), Microsoft Foundry (hosted on Anthropic) and the Claude API, which alone adds Claude Mythos Preview. This distribution applies to keep-tail compaction, a beta on the Messages API.